**We ship overseas and in bulk. My assumption is that the Shippo integration in Claude stops at one domestic label at a time. True?**

No, the Shippo connector for Claude goes further than that. For international orders it handles customs. For volume it runs batch shipments, and it can also schedule pickups and generate manifests. Those four capabilities sit alongside rate comparison, label purchase, address validation, and tracking, and all of them work against your Shippo account. The connector's listing in the Claude marketplace gives its range as running from a single package to high volume.